Reconstructing a week's events from assorted messages is the work that a company newsletter from Claude removes. The reader gets one clear summary in which updates are grouped by topic. That grouping comes at the end of Claude's process: it first goes through every channel it has been connected to, then keeps the discussions that are important, and finally arranges them under topic-based sections.